**Python SDK: how do I pass the workspace when listing its rate limit overrides?**

Give the workspace ID as the first positional argument to `client.organization.workspaces.rate_limits.list`, the SDK method for the workspace endpoint of Claude's Rate Limits API:

```python
import anthropic

client = anthropic.Anthropic()

rate_limits = client.organization.workspaces.rate_limits.list(
    "wrkspc_01JwQvzr7rXLA5AGx3HKfFUJ"
)

for entry in rate_limits:
    print(entry.group.type)
    for limit in entry.limits:
        print(f"  {limit.type}: {limit.value}")
```

Replace the sample ID with your own. Iterating pulls additional pages as needed. The results are overrides, meaning limits stored on that workspace. The default client takes an Admin API key from `ANTHROPIC_API_KEY`; a key scoped to a single workspace won't work, even though you're reading one workspace.